**Turning off pull request and Finder tools for sandboxed sessions**

Showing a file in Finder, like Claude's other actions on the Mac and its pull request tools, happens in Claude Desktop on 3P itself. An organization's launcher and the sandbox it applies to Code sessions on macOS therefore don't confine these tools. Administrators who don't want them running outside the sandbox disable them by adding two entries to `disabledBuiltinTools`: `mcp__ccd_host` and `mcp__ccd_pr`.